Savings ceiling is the sort key of the ranked shortlist, the table of candidate levers in a Claude API cost-optimization report from `/claude-api cost-optimize`. That ranking does not say which change goes in first, because diffs are applied in a different sequence: free wins, then effort and budgets, then model. So that nobody reads the table as the diff sequence, it carries the caption "ranked by savings ceiling, not application order."